**Q: Simplest Python to stream Claude on Amazon Bedrock and see what comes back?**

Call `converse_stream` with your messages and model ID, then loop over the `stream` object in the response and print each event:

```python
response = client.converse_stream(messages=messages, modelId=model_id)

for event in response["stream"]:
    print(event)
```

In this snippet, `client` is the Bedrock client, `messages` is the list holding your conversation (for example, a user message asking for a one-sentence description of a fake database), and `model_id` identifies the model. An event is one item yielded by the stream. The loop prints every event as it arrives, so you see the response come in chunks rather than all at once. The output includes all event types, not only the ones holding generated text.